**The `offline_access` scope for existing connections**

`offline_access` is the OAuth scope that yields a refresh token in Linked billing, a Claude Platform OAuth beta feature. A refresh token gets new access tokens without asking the customer again. For a customer who is already linked, three steps add it. Turn on **Offline access** on the app's **Permissions** tab in the Claude Console. Send the customer through approval again, without unlinking them, and request these scopes:

```
billing:attribution offline_access
```

Last, overwrite the stored connection ID with the new one that the code exchange returns.